During a quarterly review, an IT asset manager at a university realizes he cannot say how many AI agents are running across departments. Some were approved by his office, and he suspects others were set up without anyone asking. Cyera's Claude Marketplace listing describes a capability for this, titled "Eliminate the Visibility Blindspot." Cyera says it establishes a continuous, real-time inventory of all sanctioned and shadow agents, the first being the approved ones and the second those running outside approval. The inventory also maps each agent's dependencies, tools, and data connections. For the asset manager, that means, by Cyera's account, a list that stays current rather than a one-time count, plus a view of what each agent relies on, which tools it uses, and which data it connects to.